Claude can be connected to a company's own system, such as an internal API for booking meeting rooms, in three ways. One is direct API calls, made by an app the company builds with the Claude API. Another is a command line tool (CLI), which Claude Code runs as a terminal command. The third is an MCP server, a server that speaks the Model Context Protocol and gives Claude tools backed by the system's API.